**Two groups, two caps: which one does the Claude apps gateway apply?**

*A developer is in two IdP groups, each with a spend cap on our Claude apps gateway. I expected the bigger cap to win. Does it?*

By default it doesn't. The choice belongs to `group_limit_mode` in the `admin` block of `gateway.yaml`. Its default, `min`, enforces the most restrictive of the caps from the developer's identity provider groups. To get the behavior you expected, switch to `max`, which enforces the least restrictive one:

```yaml
admin:
  group_limit_mode: max
```

Those are the only two values. The setting is used in two places: by spend enforcement itself and by the `/effective` admin endpoint.